One volunteer in a multi-site trial attended her final appointment in March, while other sites still have visits scheduled. The data manager wonders whether "completed" should mean the same thing for her as for the trial.

The example text for Section 4.4 of the NIH/FDA protocol template, included with the clinical-trial-protocol skill in Anthropic's anthropics/healthcare repository, gives two separate definitions. A participant has completed the study after finishing all of its phases, including the last visit or last scheduled procedure shown in the Schedule of Activities (SoA), which is Section 1.3 of the protocol. The study itself ends at "completion of the last visit or procedure shown in the SoA in the trial globally." Under that wording the March volunteer has completed the study while the study remains open. The text is offered as a guide, to be customized as needed.